**Q: I run multi-turn tool loops over MCP sampling and care about caching. Did the people who designed sampling with tools say what was missing there?**

They named two things. SEP-1577 (Sampling With Tools, created 2025-09-30) listed these cache friendliness updates for Model Context Protocol sampling, where a server asks the client for a model completion:

1. **Cache awareness.** The options floated were implicit caching guidelines, explicit cache points, and a prompt cache with an explicit key.
2. **An `allowed_tools` feature.** It would enable or disable tools without breaking context caching.

Both were out-of-scope follow-ups. SEP-1577 did not add them, although it took care not to preclude them. Changes made to MCP after the SEP was finalized aren't reflected in it, so use the current specification for actual requirements.